A knitting-pattern marketplace generates Claude instruction files on a build server, which saves them under throwaway names like `tmp_4821`. The developer is about to send them one by one to Claude Platform and wonders how the main instructions will be told apart from the stitch-counting script.

The files make up a custom Agent Skill, a bundle of instructions, scripts and resources. In a Skill upload, each file is identified by the file name attached to it. With cURL, that name is the `;filename=` suffix. With the SDKs, it is the file name argument passed for the file.

So the developer attaches the intended names. The main instructions must be named `SKILL.md` and sit at the upload root or at the top of a single enclosing folder, for example `;filename=pattern_skill/SKILL.md`. The script gets its own real name the same way.